**Where identity and authorization live for non-human callers**

In a Claude API organization, identity and authorization for a non-human actor are kept in separate places. Authorization sits on federation rules, and those rules reference an identity that consists of just a name plus the organization it belongs to. That pure identity is the service account. The beta organization endpoints, including Archive Service Account, return it as a `BetaServiceAccount` object.